`error.type` carries the rejection reason whenever a trigger of a Claude Managed Agents (beta) scheduled deployment fails to create a session. A scheduled deployment runs an agent on a cron schedule, and every trigger attempt leaves a deployment run record. Among the values on failed records are `environment_archived_error`, `agent_archived_error`, `vault_not_found_error`, `vault_archived_error`, `session_rate_limited_error` and `unknown_error`. That list is not exhaustive. With the Python SDK, which sets the `managed-agents-2026-04-01` beta header automatically, the failures of one deployment print like this:

```python
for run in client.beta.deployment_runs.list(deployment_id=deployment.id, has_error=True):
    print(run.created_at, run.error.type, run.error.message)
```